Hannah runs operations for an online furniture shop and has a large set of product descriptions for Claude to rewrite. She wants to submit them as one group, see the groups her team has sent, and remove old ones.

In the Claude API beta reference, such a group is a Message Batch, a batch of Message creation requests sent together. Three endpoints match her three tasks:

```
POST   /v1/messages/batches
GET    /v1/messages/batches
DELETE /v1/messages/batches/{message_batch_id}
```

The `POST` request creates the Message Batch. The `GET` request on the same path lists all Message Batches within a Workspace, and the most recently created batches are returned first, so Hannah's newest submission appears at the top. The `DELETE` request deletes the one batch whose `message_batch_id` she puts in the path.